**October's `cost_code` totals look different on a second run**

Suppose cost for October 2026 grouped with `group_by[]=tags.claude_project[cost_code]` shows a different amount for `CC-4410` than it did earlier. One explanation is that some usage had no project when it occurred and has since moved: into its first project, into another project, or into the rows with no project. After a move, the tag value is whichever one the new project had at the time of the usage. This recalculation of a past month affects only unassigned usage from before December 15, 2026 (UTC) in Claude Platform's Usage and Cost Analytics API (beta header `analytics-usage-cost-2026-08-24`).